**Questions and Answers: Microsoft Ads Skills by PaidSync.ai and Wasted Spend**

*What is Microsoft Ads Skills by PaidSync.ai?*
It is a plugin listed in the Claude marketplace that supplies skills for Microsoft Advertising, the platform also referred to as Bing Ads.

*Which kinds of work does it cover?*
The listing gives six: building a Search campaign, recapping results, auditing an account, checking a Google Ads import, handling search terms and negatives, and checking UET and conversion goals.

*How many skills are included, and what are they called?*
There are six, one for each kind of work. Campaign planning belongs to `microsoft-campaign-build`, recaps to `microsoft-results-recap` and audits to `microsoft-ads-audit`. Imports are handled by `microsoft-google-import-check`, search terms by `microsoft-search-terms-waste`, and conversion tracking by `microsoft-uet-conversion-check`.

*Which skill should an advertiser use to look for wasted money?*
That is the purpose of `microsoft-search-terms-waste`, which is described as finding wasted spend in a Microsoft Advertising account.

*What does that skill count as waste?*
Its description names several sources of waste. One is search terms that cost money yet never convert. Another is irrelevant themes, which the skill groups by word. A third is weak syndicated search partner sites.

*Does the search terms skill look only at search terms?*
No. Alongside individual terms and the word-based themes among them, `microsoft-search-terms-waste` also flags syndicated search partner sites that are weak.